**A status with nobody's name beside it**

Reviewing security sign-offs in claude.ai, the developer of a knitting-pattern generator finds one marked Accepted risk, with an explanation but no author. An intern's account was deleted in August. Is the entry damaged?

It is behaving as designed. On the Security posture page, an attestation records how the organization stands on a security control, and its fields normally include the account of the person who attested. When that account is deleted, Anthropic keeps the fields without the person's account. The comment, the written answer saved with the attestation, is kept as well.

To check whether the intern made it, the developer can look in the Activity Feed, which can hold a separate record of who attested. Deleting the account does not delete that record. The feed's record never includes the comment.